**Briefing: Claude adoption across World Wide Technology's workforce**

*Subject.* World Wide Technology (WWT), a global technology solutions provider, and its employees' use of Claude, as reported in Anthropic's customer case study.

*Usage.* A couple hundred people at WWT used Claude in the first month. That figure grew to about 9,000 a month, which is more than any other AI tool at the company. Those employees built more than 200 custom skills.

*Leadership's reaction.* The scale was not fully foreseen. Chad Bockert, SVP of WWT's AI Transformation Office, said: "I don't think we fully anticipated the adoption that we would see across the workforce with Claude, especially around Cowork." WWT had given every employee Claude Cowork, along with Claude Code and Claude's premium models, at a workforce AI summit in April.

*Survey evidence.* WWT's most recent Great Place to Work survey at the time of the case study showed the share of employees using AI rising from 57% in 2025 to 80% in 2026. The industry benchmark was 70%, so WWT's 2026 figure was above it. In the same survey, more employees said that they are excited about AI, that they trust it is used fairly, and that AI tools help them.

*What WWT said comes next.* With hundreds of uses of Claude running, WWT's stated next step was to concentrate on those that deliver the most value to WWT and its customers. Marc DeSantis, Senior Director responsible for WWT's AI Center of Excellence, said: "This has been a year-long hackathon, for lack of a better term." He said WWT was now trying to work out what levers to pull, what constraints to put in place and what kind of governance to add.